An e-commerce company runs catalog-cleanup jobs as Claude Managed Agents sessions. Reviewing the organization's token usage, an engineer spots an account ID beginning with `svac_` that nobody recognizes. It is also absent from the list of service accounts the team set up.

There is a routine explanation. Usage from some Claude Managed Agents sessions is reported under an Anthropic-managed service account, whose ID has the form `svac_...`. This account isn't listed with the service accounts that you create, so a search of the team's own list finds nothing.

The entry appears in the usage report of the legacy Usage and Cost API (`/v1/organizations/usage_report/messages`), supported for Claude Console organizations. Reporting code that matches IDs against the team's list should allow for it. Only some sessions are reported this way, so the account's total may not cover all Managed Agents usage.